A code-migration product should work only from the files it is given, so its developer added a line to the prompt asking the assistant not to browse the internet. Claude Managed Agents (beta, header `managed-agents-2026-04-01`) offers a configuration setting for this. In the CreateAgent request body, a toolset entry in `tools` stands for a group of tools, and it can both set a default permission policy and switch individual tools off by name.

```json
"tools": [
  {
    "type": "agent_toolset_20260401",
    "default_config": { "permission_policy": { "type": "auto" } },
    "configs": [
      { "name": "web_fetch", "enabled": false },
      { "name": "web_search", "enabled": false }
    ]
  }
]
```

Here `default_config` holds the toolset's default `permission_policy`, of type `auto`. Each entry in `configs` identifies one tool with `name`, and `"enabled": false` disables it. With this entry, the migration agent has both `web_fetch` and `web_search` turned off.